After years at a litigation firm, Jonas is joining a company's in-house legal team. He has been told that European privacy law will take up part of his week, and he wants to know what that work looks like day to day.

The `compliance-check` skill in Anthropic's Legal Productivity Plugin (GitHub repository anthropics/knowledge-work-plugins) lists five common touchpoints between in-house legal teams and the GDPR (General Data Protection Regulation):

1. Reviewing vendor DPAs (Data Processing Agreements or Addenda) for GDPR compliance.
2. Advising product teams on privacy by design requirements.
3. Responding to supervisory authority inquiries.
4. Managing cross-border data transfer mechanisms.
5. Reviewing consent mechanisms and privacy notices.

The list shows Jonas that the work involves vendors, product colleagues and authorities. The skill assists with legal workflows without providing legal advice, and it advises verifying current requirements with authoritative sources.